An analyst has pulled a year of resolved cases and is about to feed them to an agent as a test. Each record still shows how a person closed the case. Anthropic's article "Don't let infrastructure slow down your agent build" describes two steps that apply here. First, the historical data is labeled and transformed into eval examples that follow the schemas defined beforehand, often with input and feedback from subject matter experts. Second, when the agent runs on those examples, each case's resolution is hidden, along with anything recorded after it. The reason is that an agent able to see those records could look up the answer.